Is your key management service saying no, or is Anthropic unable to get to it? For a Claude Platform workspace that uses a customer-managed encryption key, a Messages API request sent in that workspace answers the question through its error. A failure to reach the service shows up as `cmek_key_unreachable`. A refusal shows up under either of two names, `cmek_key_disabled` or `cmek_key_network_blocked`.